**Reviewer's notes on a draft Claude API cost report**

The draft covers a workload that calls Claude through Bedrock. The only financial input is a monthly bill total reported by the team. Figures below are the draft's own placeholders.

**Line 1: "Trimming tool schemas saves $450 a month."**
A bare dollar amount reads as a measurement, and this number is an estimate. With only a reported bill total (or only app-side `usage` logs), a savings ceiling is stated as a percentage of the current bill. Rewrite it as "up to 15% of the current bill (~ $450 at your reported $3,000/mo)". The percentage is what the report claims; the dollars are the team's own arithmetic.

**Line 2: "A second service, reviewed from code only, could save 20%."**
That service has no usage reports, no logs and no bill total. A pure code read supports relative buckets (largest, medium, small) or an order-of-magnitude band, with no specific figures. Delete the 20%.

**Line 3: "Average gap between calls exceeds the cache TTL, so caching is pointless."**
This test ignores burstiness. Simulate hits from request timestamps, or use a Poisson approximation if only volume is known.

**Line 4: every lever is listed as available.**
The draft assumes first-party Claude API features carry over to Bedrock. Check each lever's availability on that platform before sizing it, and move unsupported ones to a "skipped" list with the reason.

**Overall.** Sizing levers before touching code is the right order, since the ceilings are what sort the shortlist. The fault is presentation: a reader must be able to tell estimates from measurements.